# Decision guide: MCPB or remote connector

A developer who builds an MCP server for Claude can package it as an MCP Bundle (MCPB), a `.mcpb` file that Claude Desktop installs and runs on the user's computer, or host it as a remote connector. These questions separate the two.

**Where are the systems that the server must reach?** An issue tracker, internal wiki, or private database behind your firewall points to MCPB. So does a need for zero-trust compliance inside corporate network boundaries, or privacy-sensitive operations that should not leave the user's machine. Cloud services and public APIs with centralized infrastructure point to a remote connector.

**Does it need the computer itself?** Pick MCPB for direct filesystem access for code editing and Git operations, for locally installed tools such as Docker, IDEs, and databases, and for hardware integration or desktop application control.

**How do users authenticate?** MCPB fits authentication through existing SSO (single sign-on) and browser sessions, with no token management. A remote connector fits OAuth flows with server-side token management.

**Who needs control?** MCPB is the choice for full control over authentication, authorization, and audit logs, and for organization-level admin controls such as custom uploads and allowlists.

**What do you want to operate?** MCPB offers a one-click install with a bundled Node.js runtime and no dependencies to manage, and it needs no cloud infrastructure, VPN configuration, or firewall rules. If you need centralized updates pushed to all users, build a remote connector.

**Who is the audience?** Distribution across Claude on web, mobile, and desktop calls for a remote connector, as does a public-facing integration used by multiple organizations.